Release notes drafted by Claude Fable 5.1 for a photo-editing app come out long, dense and figurative, and the developer has been flattening them by hand each week. An instruction that defines the anti-pattern, called mannered prose, helps with dense writing from this model. It names the habit, shows examples, and asks for literal phrasing. A user message is the preferred place for it, and the system prompt also works.

```text
Mannered prose substitutes metaphor and flourish for direct statement. Instead of "a parameter worth varying," the mannered writer produces "a dial worth turning." Instead of "this point still matters," they write "this point earns its keep." The phrases exist to display the writer, not to convey the idea, and readers can tell. That is why mannered prose irritates: it makes the reader work harder so the writer can perform. It is also imprecise. Metaphors drag in connotations the writer did not choose and cannot control. The fix is to say what you mean. When a literal phrase is available, use it.
```

A much shorter instruction also tends to work:

```text
Please remove all mannered prose.
```